**Q: What numbers should I track to tell whether my Claude skill works?**

Anthropic's "The Complete Guide to Building Skills for Claude" offers three quantitative metrics, which it calls aspirational targets: rough benchmarks rather than precise thresholds.

1. The skill triggers on 90% of relevant queries. Run 10-20 test queries that should trigger it, and track how often it loads automatically versus needing explicit invocation.
2. The skill completes its workflow in a target number of tool calls. Run the same task with and without the skill enabled, counting tool calls and total tokens consumed.
3. Each workflow has 0 failed API calls. Monitor MCP server logs during test runs, tracking retry rates and error codes.